Two Messages API requests can be compared for prompt cache changes only if they ran in one organization and one workspace. Developers on Claude Models on Google Cloud (Anthropic managed) verify this by reading the workspace ID in each request URL, while developers on the Claude API look at the `anthropic-workspace-id` header returned with each response. If the earlier request ran elsewhere, passing its `id` as `previous_message_id` produces no comparison, and cache diagnostics sets the `cache_miss_reason` type to `previous_message_not_found`.